An invoice-parsing service runs as an ECS task under a tightly limited IAM role. The developer wants the task to ask AWS for signed proof of its identity and present that to Anthropic, and the infrastructure team asks exactly which permission to add.

This arrangement is Workload Identity Federation (WIF) for the Claude API using STS tokens. The task calls the AWS STS `GetWebIdentityToken` API, which returns an OIDC token asserting the caller's IAM identity. The role must be allowed to make that call, so this policy is attached to it:

```json
{
  "Version": "2012-10-17",
  "Statement": [
    {
      "Effect": "Allow",
      "Action": ["sts:GetWebIdentityToken"],
      "Resource": "*"
    }
  ]
}
```

The policy belongs on the IAM role that the workload runs as. For the invoice service that is the role its ECS task runs as, and the same policy serves a Lambda function or an EC2 instance.